The CMEK (customer-managed encryption key) external-key endpoints of the Admin API work on Claude Platform on AWS, with one gap: no validate endpoint exists there. Validation happens at the moment a key is attached to a workspace. The API isn't the only route either, since the Claude Console also lets you register keys and attach them.